A laundromat chain runs a lead agent with helper agents that handle refunds and machine service. Its Go developer wants a weekly count of the actions that were blocked or held, and has been searching the agents' replies for apologies.

Claude Managed Agents (beta) records this directly. Tool calls that the server denied or paused show up in the `evaluated_permission` field on three event types: `agent.tool_use`, `agent.mcp_tool_use`, and `agent.custom_tool_use`.

The field's spelling depends on the SDK language. Go and C# use `EvaluatedPermission`, while Java and PHP use `evaluatedPermission`. The laundromat's Go code therefore reads `EvaluatedPermission` on all three event types.

Because this is a multiagent session, the report must also list each thread's events, in addition to the session's own event list, to cover the tool calls of the helper agents.